Aisha installed `hello@example-marketplace` and is separately building a local plugin called `hello-plugin`. The names look different, so she expects both to run when she starts Claude Code in a terminal with `--plugin-dir`. Only her local one does.

Claude Code resolves plugin name conflicts by comparing manifest names, the `name` that each plugin declares in its own manifest. The label under which a marketplace lists a plugin can differ from that. Aisha opens the installed plugin's manifest and finds:

```json
"name": "hello-plugin"
```

The two plugins therefore share a name. An enabled `--plugin-dir` plugin outranks an installed marketplace plugin, so her local `hello-plugin` replaces `hello@example-marketplace`. The replacement is silent, and `claude plugin list` still shows the marketplace row as enabled. When one plugin seems to have displaced another, the manifests are what Aisha should compare.